An Enterprise organization whose compliance team already has policies can apply them to Claude prompts through an allow or deny verdict issued by the organization's AI security server. Once Claude has been pointed at that server, a governed prompt waits for the verdict to come back. Anthropic's name for this hold-and-check arrangement is inference hooks, which it announced as a beta on August 5, 2026.